About 1 million pull requests per quarter, across enterprise customers, was the review volume that Anthropic's customer story reported for Qodo, a company that uses Claude to check code quality. Waiting on review at the pull request stage often holds up releases, and Qodo's answer is a product that returns reviews instantly using Claude. That product, which handled the quarterly volume, is Qodo Merge.